**Step 1 of `daily-production-report`: confirming freshness**

`daily-production-report` is the skill in Anthropic's Claude for Manufacturing plugin that produces a plant's morning production report. Its first numbered step confirms data freshness through `data-consolidate`, the skill that supplies the consolidated dataset. It checks two things: that skill's data quality report and the `as_of` value on each row. If last night's export did not land, the report says so at the top, directly under any safety block. Nothing about data age goes above a safety-flagged record, not even a one-line note.